Hobbyist programmer Felix has written a Bash script on his Linux laptop that prints a one-line summary for the bottom of Claude Code. He isn't sure what connects the script to the interface, or whether he must restart afterwards.

Building a Claude Code status line by hand takes three steps. First, he saves the script, for example to `~/.claude/statusline.sh`. Second, he marks it executable so the shell can run it:

```bash
chmod +x ~/.claude/statusline.sh
```

Third, he points the `command` of the `statusLine` setting to the script in `~/.claude/settings.json`:

```json
{
  "statusLine": {
    "type": "command",
    "command": "~/.claude/statusline.sh"
  }
}
```

A restart is unnecessary. Claude Code reloads settings automatically and runs the script as soon as he saves the settings file, and the status line appears at the bottom of the interface.